Planning to have Claude return product IDs or other lookup values through structured outputs, as the limit that keeps an offering non-promptable? One configuration deserves a check first. With some models, structured outputs are among the features that get turned off or changed when a builder uses a customer-managed key. Builders in that position should review what the customer-managed key affects, because a non-promptable offering needs limits that its product actually enforces.